**Q: I assumed that editing a Workspace through the Claude platform's beta organization API would be a PATCH or a PUT. Is that right?**

No, the update is a `POST`. In the beta organization API, reading and updating a single Workspace share one path, `/v1/organizations/workspaces/{workspace_id}`. Send `GET` to that path to retrieve the Workspace, and send `POST` to it to update the Workspace:

```
GET  /v1/organizations/workspaces/{workspace_id}    # Get Workspace
POST /v1/organizations/workspaces/{workspace_id}    # Update Workspace
```

Replace `{workspace_id}` with the ID of the Workspace you mean. Keep the ID in the path when updating, because a `POST` to `/v1/organizations/workspaces` without an ID is the call that creates a Workspace.